# Lab notes: per-model prompts with Claude Sonnet 5.5 and Claude Opus 5.5

A fixed system prompt for each model looks safe, because neither prompt ever changes. On the Claude API it can still invalidate preserved thinking. A `thinking` block's signature records the conversation that preceded it, and the prefix check compares that record with the request in which the block is replayed. When one model that runs the check reads a block from another model that runs it, the block was minted under one prompt or tool set and arrives under a different one.

Behavior observed on 2026-12-16 on the Claude API, with each model given its own prompt or tools and `prefix_mismatch_behavior` in `"error"` mode:

| Route | Result | Failing block |
|---|---|---|
| Sonnet 5.5 to Opus 5.5 | 400 on the switch | Sonnet 5.5's |
| Opus 5.5 to Sonnet 5.5 and back | 400 on the return | Sonnet 5.5's |

In `"drop_block"` mode only the other model's blocks were dropped.

Two conditions avoid the break. The other model's blocks may carry no conversation record, which was observed with Claude Opus 5. Or the current model may be unable to read the blocks, in which case they never reach the prefix check.

The working rule follows: a pair of models where one checks the other's blocks must share `system` and `tools`. Any other model is free to use its own, as long as they hold still across its turns.

When testing such routes, treat `prefix_diff.py` output as a lead. The script passes a round trip through a model that doesn't run the check (matched by Claude API ID) if the return restores the earlier `system` or `tools`. In other cases it has no knowledge of who reads whose blocks, and it flags the first switch and returns carrying new blocks even where the API accepts them. Confirm each flag with the probe.